**If my plugin works in Claude Code, can I assume it behaves identically in chat and Cowork?**

You can't assume that. Claude Code supports more plugin component types than the other Claude surfaces, chat and Cowork, so a plugin built around Claude Code may include pieces that another app never loads.

Agents and hooks are the usual examples of components that only some apps load. They load in Cowork and Claude Code. Chat ignores them without an error, except in a conversation with the unified Claude experience, which combines chat and Cowork. Skills and commands load in all three, though chat treats a command as a skill.

Design for the narrowest app you care about. If you're targeting Claude Code alone, its plugin authoring docs are the full reference for components exclusive to it.